For an electronics-repair troubleshooting bot on the Claude API, a developer had a model rate every test case from 1 to 10. A case rated 4 told her nothing about what to fix.

A per-case LLM auditor, one isolated model call that inspects one eval case, instead answers yes/no on seven issues and adds a one-line reason only for a yes:

- `ambiguous`: could two careful experts reasonably disagree on the correct answer?
- `gold_suspect`: does the reference answer look wrong, incomplete or arguable?
- `answerable_from_memory`: could a well-read model answer without the intended work?
- `grader_too_strict`: would clearly correct answers be rejected?
- `grader_too_lenient`: would clearly wrong answers be accepted?
- `trivially_cheatable`: does a shortcut satisfy the grader without solving the task?
- `other`: would anything else make the result misleading?

The auditor is told to be conservative and flag only when reasonably confident.